How many beta headers does a prebuilt self-hosted worker call for? One is listed as required. No separate header is named for always-on workers, which poll the queue continuously, or for webhook-triggered workers, which wake on `session.status_run_started`. For this beta part of Claude Managed Agents, available on the Claude API and Claude Platform on AWS, the single listed value is `managed-agents-2026-04-01`.